Overriding a setting for one fallback model can yield a combination which that model doesn't accept. In the Claude API's server-side fallback beta, the request with an entry's settings applied must be valid for the model that the entry names. When it isn't, edit the offending field on the `fallbacks` entry, following the reason given at the end of the 400 error: "the effective fallback request for '{entry}' is invalid with `fallbacks[].{field}` overridden: {reason}".